# Code review: a shell check for telemetry workspaces on Claude Platform on AWS

A teammate submitted a script that prints the workspaces on a telemetry destination's workspace list. The organization uses Claude Platform on AWS.

```bash
RESP=$(curl https://aws-external-anthropic.$AWS_REGION.api.aws/v1/organizations/telemetry_destinations/$DESTINATION_ID/workspaces \
    -H 'anthropic-version: 2026-10-21' \
    -H "Authorization: Bearer $ANTHROPIC_API_KEY")
[ "$(echo "$RESP" | jq '.data | length')" -eq 0 ] && echo "destination is misconfigured"
echo "$RESP" | jq -r '.data[].telemetry_destination_id'
```

**Comment 1: the authentication belongs to another platform.** The host is correct for Claude Platform on AWS, but the bearer API key is the form used with `api.anthropic.com`. On AWS, List Telemetry Destination Workspaces is signed with SigV4, the AWS request-signing scheme, and carries the session token and the workspace ID as headers:

```bash
curl https://aws-external-anthropic.$AWS_REGION.api.aws/v1/organizations/telemetry_destinations/$DESTINATION_ID/workspaces \
    -H 'anthropic-version: 2026-10-21' \
    --aws-sigv4 "aws:amz:$AWS_REGION:aws-external-anthropic" \
    --user "$AWS_ACCESS_KEY_ID:$AWS_SECRET_ACCESS_KEY" \
    -H "x-amz-security-token: $AWS_SESSION_TOKEN" \
    -H "anthropic-workspace-id: $ANTHROPIC_AWS_WORKSPACE_ID"
```

**Comment 2: an empty `data` array does not prove a misconfiguration.** When a destination's `workspaces.type` is `all`, the destination keeps no workspace list and this endpoint answers with an empty page. The script would print its warning for every destination of that kind, so the message should go or should take `workspaces.type` into account.

**Comment 3: the last line prints the wrong field.** An entry in Anthropic's example 200 response has four fields: `created_at` (a timestamp), `telemetry_destination_id`, `workspace_id`, and `type` with the value `"telemetry_destination_workspace"`. The script prints the destination's ID, while the goal is the workspaces. The corrected line is:

```bash
echo "$RESP" | jq -r '.data[].workspace_id'
```